**Q: Am I right that the business profile check in the Small Business plugin's content-strategy skill only applies to QuickBooks, not PayPal or Square?**

Yes. PayPal and Square do not require profile setup. With QuickBooks as the data source, Anthropic's content-strategy skill has Claude run a pre-flight check before pulling sales data. Claude calls `company-info` to see whether the `Industry` field is populated. If it is missing or reads "Unknown", Claude asks which industry the owner is in, such as retail, services or SaaS, because the business category determines the right seasonality benchmarks. Claude saves the answer with `quickbooks-profile-info-update` and confirms: "Profile updated. Ready to pull your sales data." When the industry is already set, Claude moves straight on.